**Q: Before I build a sampling settings screen for our Claude API app, what should I check first to know whether those settings will be accepted?**

Check the API version before the model. On version `2026-10-21`, no Claude model accepts `temperature`, `top_p` or `top_k`. Sending any of the three gets a 400 error, whatever the value and whether or not thinking is on, so a sampling screen would have nothing to control there.

The model starts to matter only on version `2023-06-01`. There, Claude Opus 4.6, Sonnet 4.6, Opus 4.5 and Haiku 4.5 allow real ranges when thinking is off, while Claude 4.7 and later models and Claude Mythos Preview take only `temperature` 1 or `top_p` 0.99. If your app targets `2026-10-21`, leave all three fields out of the request.